**Beta token** is the label for a credential shown on some research preview MCP tunnels in Claude Enterprise. Setup tokens and connect tokens offer **Revoke** in their three-dot menus, but a Beta token has no such option. If it could be exposed, an Owner (the Owner or Primary Owner role) rotates it instead. Rotation disconnects the tunnel clients that use the token. The Owner also contacts the organization's Anthropic account team.